Starting a task on one device and looking in on it from web, desktop, or mobile no longer depends on Dispatch. Anthropic's December 11, 2026 changelog entry, which announced that Dispatch was retired, explains that cloud execution now covers this: Claude Cowork is able to run in the cloud.